The `charts/tunnel` Helm chart is rendered before it is applied when upgrading an MCP tunnel in Claude Enterprise. Run this from the directory that holds `values.yaml`, with the chart version and digest that you verified:

```bash
helm template mcp-tunnel \
  oci://us-docker.pkg.dev/anthropic-public-registry/charts/tunnel:<chart-version>@<chart-digest> \
  -n mcp-tunnel \
  -f values.yaml > rendered.yaml
```

An install with another name uses that name in place of `mcp-tunnel`. Check which install you are naming, because chart 3 must never go over a research preview install of chart 2. With Argo CD or applied `helm template` output, nothing stops chart 3 from replacing it.